**Q: Our Claude Code managed settings already set `CLAUDE_CODE_AUTO_MODE_MODEL`, and now I'm adding `autoModeClassifierModel` for Claude Desktop on 3P. Which wins?**

The managed-settings value does. `CLAUDE_CODE_AUTO_MODE_MODEL` is Claude Code's environment variable for the model behind the built-in Auto mode safety check. When it's set in Claude Code managed settings on the device, tasks and local Code sessions use it in place of `autoModeClassifierModel`. This holds from Claude Desktop 5.11492.5 onward, and earlier versions ignore the managed value. That version boundary is the trap: if the two IDs differ, a device silently switches to the managed value when it updates to 5.11492.5 or later. Put the same model ID in both places to avoid the surprise.